The founder of a fiction-writing app is building a cost forecast. She likes the idea of letting the platform pass a refused scene to a second model, but she assumes the convenience carries a surcharge and has left a blank row in her spreadsheet for it.

That row can be deleted. Server-side fallback, the beta Claude API feature (header `server-side-fallback-2026-07-01`) that retries a refused request on another model, has no extra charge. Cost is worked out per attempt, where an attempt is one model's try at the request, and each attempt is billed at the model prices of the model that ran it.

Suppose `claude-fable-5` starts a scene, declines partway, and a fallback model finishes the job. The first attempt is priced at `claude-fable-5` rates and the second at the fallback model's rates. Her forecast therefore needs the prices of each model that might run.